Deployment and construction are separate jobs for Canopy, the JIRA-like app in Anthropic's AWS re:Invent 2025 demo. A CI/CD pipeline deploys it, with GitHub Actions running `cdk deploy` and an S3 sync, while the autonomous coding agent builds the application and does not deploy it. This division of labor is stated in the Canopy build plan, a file in the archived GitHub repository anthropics/riv2025-long-horizon-coding-agent-demo.